**One aggregated row per plugin over many days**

Plugin usage for a span of days can come back as one row per entity covering the entire period. The beta Claude API endpoint `GET /v1/organizations/analytics/plugins` calls this range-rollup mode, and it works like the same mode on `/skills`. The range begins on an inclusive UTC date written YYYY-MM-DD, which may not precede 2026-01-01, and a request in this mode must not also include `date`. The parameter that turns it on is `starting_date`:

```
?starting_date=2026-03-01
```